A build engineer finds that a Claude Code session running on the company's own machines was moved in the waiting line overnight, and she wants to know whether an admin did it. The Compliance API activity feed, `GET /v1/compliance/activities`, keeps a record of this. Its `claude_code_runner_pool_session_queue_updated` activity is written when an admin changes where a session stands in the queue of its self-hosted runner pool. Three kinds of change are covered: requeuing the session onto a different runner, dismissing it from the queue, and re-admitting it for another attempt at provisioning a runner. The `action` field says what changed and holds `"dismissed"`, `"provisioning_retried"`, `"requeued"` or `"unspecified"`. She can limit the feed to these entries with the `activity_types[]` filter and keep paging until `has_more` is `false`.

```
GET /v1/compliance/activities?activity_types[]=claude_code_runner_pool_session_queue_updated
```